While reviewing a pull request, a tech lead notices that a teammate ran plain `cargo add anthropic`, and he wonders what came switched on without anyone asking. The `anthropic` crate is Anthropic's Rust SDK for the Claude API, in public beta, and three of its Cargo features (optional parts selected at compile time) are enabled by default.

The first, `rustls`, provides TLS for the default HTTP client through rustls, with aws-lc-rs as the crypto provider, and it enables the `reqwest` feature. The second, `log`, forwards the crate's events to the `log` crate if no `tracing` subscriber is installed. The third, `managed-agents`, enables the Managed Agents methods of `client.beta()`. Other features, such as `admin`, `http2`, `schemars` and the cloud platform clients, are not among the defaults.